# How to hand off a Claude project before leaving a Team or Enterprise organization

In Claude's Team and Enterprise plans, a project that is set to private becomes unreachable for the rest of the organization once its member is removed from the account. If you are leaving and colleagues need the work, change the project's permissions while you are still a member.

1. **List the work worth passing on.** Identify which of your projects have private visibility. Other members will not be able to access these after your removal.
2. **Choose an audience for each one.** You have two options: let everyone in the organization edit the project, or invite specific users.
3. **Adjust the permissions.** For the organization-wide route, set the project so that everyone in the organization can edit it. For the named-user route, invite the people you want and grant them "Can edit" permissions.
4. **Tell colleagues where to look.** The location after your removal follows from how you shared the project:
   - A project shared with the entire organization appears under the "Team" tab. Remaining members can view or edit it there, depending on their permissions.
   - A project shared with specific users only appears under the "Shared with me" tab, for those specific users.

Suppose you keep a private project for a product launch and two teammates will continue the work. Invite both and grant them "Can edit", and they will find the project under "Shared with me" after you are removed. If the whole organization should have it, share it organization-wide, and it will be under "Team".